**Q: We run a mix of Opus and Sonnet versions, some through the Messages API and some through Managed Agents. How far back does effort support go?**

On the Claude API, you only need one list, because the Messages API and Managed Agents support the effort parameter on the same models. In the Opus family, effort is available on Claude Opus 5.6, 5.5, 5, 4.8, 4.7, 4.6 and 4.5. In the Sonnet family, it is available on Claude Sonnet 5.6, 5.5, 5 and 4.6. The oldest listed versions are therefore Claude Opus 4.5 and Claude Sonnet 4.6, and Claude Opus 4.5 is deprecated on Anthropic-operated platforms. These lists describe the Claude API; other platforms, such as Amazon Bedrock, have their own model lists for effort.